# Worked example: three maintenance tasks on user profiles

A platform has registered its end customers as user profiles with the beta User Profiles API on platform.claude.com. An engineer has three jobs to do, and each maps to particular endpoints.

**Task 1: look at the most recently added customers.** The engineer calls List User Profiles, which returns the user profiles in the organization. The default order is newest first, so recent registrations come at the top.

```
GET /v1/user_profiles
```

**Task 2: correct one detail on a profile.** The engineer begins with Get User Profile, which fetches a profile by ID so that the details stored for it can be checked.

```
GET /v1/user_profiles/{user_profile_id}
```

One detail is out of date, so the engineer calls Update User Profile on the same path, this time with POST, and sends only the field to be changed. Every field left out of the request keeps its current value.

```
POST /v1/user_profiles/{user_profile_id}
```

**Task 3: handle a closed account.** Another end customer has closed their account, which is a typical reason to delete a profile. The engineer calls Delete User Profile with that customer's profile ID.

```
DELETE /v1/user_profiles/{user_profile_id}
```

Tasks 2 and 3 use one path, `/v1/user_profiles/{user_profile_id}`, with three methods: GET reads the profile, POST changes its details and DELETE removes it.